# True or false: five claims about async tools

Async tools on the Claude Messages API let an application answer a slow call with a running result (`status: "running"`) and deliver a late result afterward. Claude calls a declared wait tool when it has nothing else to do or say until then.

**1. A `tool_choice` of `any` never selects the wait tool.**
False. The wait tool counts as one of the request's tools, so `any` can pick it and `tool` can name it, wherever the model and the thinking setting permit forced tool use. As an entry in `tools`, it also shows up in token counts, and adding it invalidates the prompt cache.

**2. `fallbacks: "default"` guarantees that another model handles a refusal.**
False. In a request with the wait tool, a running result or a late result, server-side fallback skips models without async tool support. The refusal stands if that leaves no model for its category.

**3. A conversation with async calls can still be compacted.**
True. Compaction at a token threshold, the `compact_20260112` edit, is supported. It is not the `compaction` parameter, which returns a 400 error when `messages` has a running or late result.

**4. Any `compaction` block replaces the history before it.**
False. When no summary is generated, the block's `content` is `null`, the API ignores the block, and nothing is compacted. The original messages must be kept. They must also be kept if a call was still running at the block.

**5. A response that matches the structured output schema means that the job is done.**
False. Claude can end its turn while a call is running. Add a schema field that reports whether the work has finished, or look at the application's running calls before treating the JSON as final.